A crossword publisher's deployment script is meant to get Claude checking puzzle grids. The script's author put "begin the checking job" at step one and planned to describe the checker afterward. Claude Managed Agents (beta `managed-agents-2026-04-01`) needs those steps the other way around.

An agent is the definition that holds the `model`, `system` prompt and `tools`. A session is a run started from that definition, and its request has to point at an agent that already exists. Over raw HTTP, the script therefore runs in this order:

1. `POST https://api.anthropic.com/v1/agents` creates the agent and returns an ID such as `agent_abc123`.
2. `POST https://api.anthropic.com/v1/sessions` starts the session and passes that ID in its `agent` field, for example `"agent": "agent_abc123"`.

Until step one has returned, the script has no ID to put in step two.